To confirm which quarter a company reported and to obtain its reported numbers, Claude is directed to open and read the earnings press release itself. The usual place to look is the "Press Releases" or "News" area of the company's investor relations site, where a PDF or HTML copy may be posted. Claude then compares the document's date with the release date it identified earlier, in Step 1; the two should agree and lie within the last 1-3 months. These instructions come from the earnings-analysis skill in Anthropic's financial-services GitHub repository (earnings-reviewer plugin).